The generated-file and artifact endpoints of the Claude Compliance API word their 404 `not_found_error` messages as follows:

- Generated-file metadata endpoint: `Generated file not found`
- Generated-file content endpoint: `Generated file content not found` or `File content not found`
- Either generated-file endpoint: `File not found` or `Chat conversation not found`
- Either artifact endpoint: `Artifact version not found`

The wording depends on the endpoint, the form of the ID and what is missing. The fix does not vary, and it starts with looking up the chat that the ID came from.